**When search results are filtered by default**

Getting web search results trimmed to their relevant parts, without turning anything on, takes two things in a Messages API request. First, the model has to be Claude 4.6 or a later model. Second, the web search tool's `type` has to be `web_search_20260209` or a later version. With that pairing, Claude runs code that filters what its searches return before the content reaches the context window. This default behavior is named dynamic filtering.